The Intralinks DealCentre AI listing on the Claude marketplace sums up what its MCP server's tools achieve as a set. In the listing's words, together they "let dealmakers query, monitor, and drive an active M&A data room from within Claude, rather than switching to the DealCentre web app." DealCentre AI is Intralinks' AI-enabled dealmaking platform.